**Q: Once the user finishes in the browser, how does my MCP server tell the client it's done?**

With a `notifications/elicitation/complete` notification. MCP proposal SEP-1036 (created 2025-07-22) says servers SHOULD send it when an out-of-band interaction started by URL mode elicitation is completed. URL mode is the elicitation mode that directs the user to an external URL, so the client otherwise does not learn the outcome. The notification lets the client react programmatically if appropriate.

```json
{
  "jsonrpc": "2.0",
  "method": "notifications/elicitation/complete",
  "params": {
    "elicitationId": "550e8400-e29b-41d4-a716-446655440000"
  }
}
```

The `elicitationId` is the one from the original `elicitation/create` request. Because SEP-1036 is a Final record that omits changes made after finalization, confirm the requirement against the current MCP specification.